**Q: A teammate told me that errors 3704 and 3710 in the Zoom Meeting SDK for Web are two numbers for the same problem, a mistyped key. Is that right?**

No, they describe different problems with different fixes. The error-code reference in the Zoom plugin for Claude, part of Anthropic's knowledge-work-plugins repository, lists `3704` as API_KEY_INVALID: the SDK Key/Client ID is invalid, and you should verify your SDK credentials in Marketplace.

Error `3710` is API_KEY_DISABLED, which means the SDK Key has been deactivated. For that one, the reference gives two options: re-enable the key in Marketplace, or create a new app. Both codes are filed under authentication errors in the 3000-3999 meeting validation range.